When Claude asks where to sync a design system that has moved to an artifact on claude.ai, the answer is that artifact's link. You find it by selecting the design system at claude.ai/settings/design-systems, and you need editor access from the owner if the artifact isn't yours. The question comes up after you run `/design-sync` in Claude Code. Review the files to be replaced or removed, since the result is irreversible. These steps apply to repositories that previously synced to standalone Claude Design (claude.ai/design), which is now closed.